**Alerting policy for Managed Agents workflow runs**

This policy covers workflow runs in Claude Managed Agents (beta). A run executes a program that an agent wrote, and its agents work in session threads.

**Signals and where they arrive.** Thread webhooks fire for a run's threads as for any child thread, but `workflow_run.*` events trigger no webhooks, so the monitor reads the session's primary stream. That stream shows each run thread being created and turning running, idle or terminated. Message events are absent from it, and a responder who needs them opens the thread's stream.

**Warn on `session.error`.** The event lands on the failing thread's stream when the model, an MCP server, credentials, billing or another dependency fails. It isn't the end of a run. It leads to one only if a run thread fails because of it and the workflow lets that failure end the run, which then reports `program_error`.

**Page on an error result.** In `workflow_run.status_ended`, an error sits one level inside `result`:

```json
{"type": "error", "error": {"type": "timeout_error", "message": "..."}}
```

The Python rule, applied to the raw event JSON:

```python
def alert_for(result):
    if result["type"] == "error":
        err = result["error"]
        return "page", f'{err["type"]}: {err["message"]}'
    if result["type"] in ("completed", "stopped"):
        return "none", result["type"]
    return "note", "run ended some other way"
```

The first branch doesn't compare `err["type"]` against a list, so an error type that the monitor doesn't know still pages. Putting `message` in the alert is fine because it is safe to log. The last line covers an unrecognized `result.type`, which means that the run is over without being classed as an error.